A store manager tells a customer that another branch has the jacket in her size, only to learn that it sold yesterday. The stock figures on his screen are a day old, and he asks head office whether that can be fixed.

The platform modernization sample scenario in Anthropic's Code Modernization Playbook deals with this kind of lag. An unnamed retail chain used Claude Code to convert its self-hosted infrastructure to AWS Lambda functions, which are serverless functions. The conversion turned cron-based automation, meaning jobs that run on a fixed schedule, into real-time updates.

According to the scenario, the transformation eliminated the 24-hour delay in inventory updates and enabled real-time stock checks across stores. Those two outcomes are the playbook's claims about its sample retailer, and they correspond to what the manager lacked at the counter.